Keeping one client's context from leaking into another's requires each client or matter to be isolated in its own workspace. Those workspaces can be created, listed, switched and closed through five options: new, list, switch, close and none. The feature applies only to multi-client private practice, and in Anthropic's Claude for Legal `privacy-legal` plugin it is reached through the command `/privacy-legal:matter-workspace`.